Summaries of dozens of subleases are easier to compare and process when every one follows the same pattern. Anthropic's Python example for Claude Opus 5.6 gets that pattern by stating the format and then showing it. The result is a tagged summary whose sections a program can separate afterward. The technique is bullet points nested within XML headers, requested with these prompt lines:

```text
Provide the summary in bullet points nested within the XML header for each section. For example:

<parties involved>
- Sublessor: [Name]
// Add more details as needed
</parties involved>
```